"owner-supplied, not pulled" is the label on a business snapshot built from the owner's own answers because every connector was unavailable. To get those answers, Claude sends a single short message asking about current cash and cash roughly a week earlier, overdue invoices and bills, this week's sales against a normal week, and existing worries. Sections with no number are left out of the otherwise identical one-page report. Halting, or telling the owner to go connect things, is ruled out by the business-pulse skill in Anthropic's small-business plugin, which counts this case as supported.